**Does server-side compaction invalidate thinking?**

*If changing history breaks replayed thinking blocks, surely the Claude API's own compaction and context editing break them too? They rewrite the context, after all.*

They don't. The preserved-thinking check, which verifies that the conversation before a replayed `thinking` block is unchanged, runs on the request as you sent it. Whatever the API adds or rewrites server-side falls outside that comparison: server-side compaction, context editing, thinking clearing, and text the API injects on its own. When you're tracking down why thinking failed to verify, set those server-side rewrites aside and compare the conversation content your client actually sent from one request to the next.